**Script-written prompts on Bedrock, Vertex and Foundry**

An automation developer at an insurance broker uses Claude Code on Vertex. Her workflow scripts build prompts in code and pass them to subagents. She asks whether the safety check treats those generated prompts as though she had typed them.

Since Claude Code 2.1.277 it does not. On Bedrock, Vertex and Foundry, that release changed workflow scripts' computed `agent()` prompts to reach the subagent framed as script-authored text, so the safety classifier does not read them as the user.

A second change in the same release applies to those three providers. The Bash sandbox instructions switched to the first-party wording, which frames the sandbox as the boundary of what the task was given. Her Vertex sessions receive both changes, as would a colleague's sessions on Bedrock or Foundry.